**Investigated a flagged EFS Case on Bedrock and found nothing wrong. Can I leave a short explanation in the file along with the result?**

Leave the explanation out of the response file. For Enterprise Frontier Safeguards (EFS) on Amazon Bedrock, a Safety Case response may contain only six fields, and a response with any other field is dropped. A finding of no violation looks like this:

```json
{
  "schema_version": 1,
  "case_id": "<id from the Case file>",
  "submitted_at": "2026-12-17T19:12:40Z",
  "determination": "no_violation",
  "policy_categories": [],
  "verdicts": []
}
```

Copy `case_id` from the Case file under `review-cases/`, put a timestamp in that format in `submitted_at`, and keep both arrays empty. Save it in the bucket as `review-responses/CASE_ID.json` within 7 calendar days of the Case's arrival.